Editing an earlier message in a Claude chat creates a different version of that chat. The new version has its own artifacts, which are the docs, decks, designs, dashboards, and similar items that Claude opens beside the conversation. Because the versions are distinct, you can explore another direction from that point in the chat without losing the work you had already done.